Editing application code is one part of taking the Anthropic Python SDK from 0.x to 1.x. An engineer planning the work also has to know the lowest Python version that the new major version accepts and the command that upgrades the package. Neither has to be guessed, because the same guide that lists the breaking changes states these two details. It is the `MIGRATION.md` file in the `anthropics/anthropic-sdk-python` repository on GitHub.